Seventeen tools appear on one Claude marketplace listing, running from search-designs at the top to get-design-generation-job at the bottom. Their names span locating and reading designs, bringing designs in from a URL, exporting them, organizing folders, adding comments and generating new designs. All 17 belong to the Canva connector, which lets users work with Canva designs directly from Claude.